**The polling loop in tres-report-create**

Step 2 of the `tres-report-create` skill (TRES Finance plugin for Claude Code) polls a report by name and acts on its `status`. `IN_PROGRESS` means waiting about 60 seconds, for example with `sleep 60` in a shell, and querying again. `DONE` means the `link` field holds the presigned download URL. `ERROR` means the generator rejected the inputs, so Claude reads the failure message, corrects the params and re-triggers instead of silently repeating the same call. The loop runs up to 10 times.